MCP 2.x support for in-process SDK MCP servers was added in version 0.2.140 of the Claude Agent SDK for Python. The SDK began supporting the `mcp` package's 2.x releases alongside 1.x and widened its dependency range accordingly. Cancelling a tool on interrupt is supported on mcp 2.x. The `claude_agent_sdk.ToolAnnotations` type accepts hint names in both camelCase and snake_case, whichever mcp version is installed. The widened dependency is:

```
mcp>=1.23.0,<3.0.0
```